A freelancer who runs a C programming tutor tracks spending by multiplying every request's tokens by the prices of Claude Opus 5.5, the model named in the request. Some questions, though, get declined and are then answered by a different model in the same call, so the spreadsheet applies one price list to two models.

Those handovers come from server-side fallback, a beta on the Claude Messages API, and it bills each attempt at the prices of the model that ran it. The response separates the attempts in `usage.iterations`. An entry of type `message` can show the attempt on `claude-opus-5-5`, and an entry of type `fallback_message` means that a fallback model ran. Each entry carries its own `model`, `input_tokens`, `output_tokens`, `cache_read_input_tokens` and `cache_creation_input_tokens`. The cost tracker should therefore go through the entries one at a time and look up prices by each entry's `model`.